Jordan Christensen, SVP of Data and AI Engineering at the healthcare software company League, told Anthropic that he uses other agentic coding systems and platforms as well but keeps coming back to Claude because of trust. In his experience, Claude does the thing he needs done and keeps handling harder problems as he gives them. He added that every release he has picked up let him hand off something he was still doing by hand a month before.